**When a document-based answer looks like recall**

An answer that Claude draws from a provided document can look, to the person reading it, like output from training data or memory. Nothing tells the reader that particular documents were involved, and there is no route to check the claims. The fix is to tie each part of the response to the exact passage behind it, which is the job of Claude's citations feature, usable with Claude on Google Cloud's Vertex AI.